**Sonnet 4.6 with 1M context: plan coverage**

Sonnet 4.6 with 1M context, the `[1m]` variant that raises the model's context window to 1 million tokens in Claude Code, requires usage credits on every subscription plan. That means Pro, Max, Ultra, Team, and Enterprise alike. It differs from Opus 4.6 with 1M context, which Max, Ultra, Team, and Enterprise subscriptions include.